**`inline-tools-2026-09-15` and the fallback where it's missing**

`inline-tools-2026-09-15` is the beta header that lets a Claude request introduce a tool unknown at the start of the conversation, by defining it in a `tool_addition` block of a system message. Not every platform takes this header. Where it's absent, put the new tool at the end of `tools` with `defer_loading: true`, which doesn't count as a change for preserved thinking, then offer it by name using the beta header `mid-conversation-tool-changes-2026-07-01`.